**Changing a conversation that is already under way**

A Messages API request to Claude repeats earlier material: the `system` prompt, the `tools` list and prior messages. Editing `tools` can invalidate the prompt cache, and edits to any of the three can make a thinking block fail the prefix check. Three betas from September 2026 address such changes.

**Tools.** On September 22, 2026, the `inline-tools-2026-09-15` beta header on the Claude API allowed tools to be defined inside a mid-conversation system message. A `tool_addition` block there could carry a complete definition:

```
tool: {"type": "tool_definition", "definition": {...}}
```

A developer could thus introduce a tool, revise its schema or move a server tool to a newer version while `tools` and the prompt cache stayed intact. The header also covered adding and removing tools by reference. With the MCP connector's `mcp-client-2026-09-15` beta header added, the definition could be an MCP toolset.

**History.** On-demand compaction reached beta on the Claude API on September 14, 2026, under `compact-2026-09-04`. The API returns a signed `compaction` block summarizing the messages sent. Later requests put that block first, replacing those messages, and recent turns may follow it word for word. On models with preserved thinking, the thinking in those kept turns can stay valid.

**Finding stray edits.** Also on September 14, the `thinking-binding-controls-2026-08-01` beta header added `thinking_mismatch_allowed` as a second entry type in `input_transformations`. Each entry identifies a thinking block that failed the prefix check and still reached the model unchanged, since the API did not enforce the check on that request. A log of these entries points to edits of `system`, `tools` or earlier messages, which can be fixed before enforcement is turned on with `prefix_mismatch_behavior`.